**The round-trip step in the Claude Cookbook's agentic search harness**

The round-trip step of the Claude Cookbook's Python agentic search harness (published June 25, 2026) prepares the next Messages API call in two moves. First it appends every content block of the response as one assistant turn. Then it calls `truncate_to_last_compaction`, a cookbook helper that drops history preceding the most recent `compaction` block, the point where the server summarized the conversation. The helper always keeps `messages[0]`, the original user prompt.

```python
def truncate_to_last_compaction(messages: list[dict]) -> list[dict]:
    for mi in range(len(messages) - 1, 0, -1):
        content = messages[mi].get("content")
        if not isinstance(content, list):
            continue
        for bi in range(len(content) - 1, -1, -1):
            blk = content[bi]
            if isinstance(blk, dict) and blk.get("type") == "compaction":
                trimmed = {**messages[mi], "content": content[bi:]}
                return [messages[0], trimmed, *messages[mi + 1 :]]
    return messages

messages.append(
    {
        "role": "assistant",
        "content": [b.model_dump(exclude_none=True) for b in response.content],
    }
)
messages[:] = truncate_to_last_compaction(messages)
```